**`@anthropic-ai/claude-agent-sdk`**

`@anthropic-ai/claude-agent-sdk` is the package name of the Claude Agent SDK for TypeScript and JavaScript. It replaced `@anthropic-ai/claude-code`, the name under which the SDK was distributed while it was called the Claude Code SDK. The new name is what a TypeScript or JavaScript project uses for installation with npm, in its import statements and in `package.json`.

```bash
npm install @anthropic-ai/claude-agent-sdk
```